The flagged-message footer line was added in Claude Code 2.1.332 (November 25, 2026). It stays on screen while a flagged message has the session on a different model. The line remains there until the user picks a model with the `/model` command.

```
/model
```